**The Descriptive label on the Security posture page**

Descriptive is the page label for four `status` values returned by the Claude Compliance API:

- `descriptive`: an information-only control, reported and not rated. Its attestations are never shown.
- `not_applicable`: the control does not apply to the organization.
- `not_evaluated`: the setting, or another setting that decides whether the control applies, could not be read.
- `attestation_not_enabled`: a manual control that nobody can attest to.

The first three have the `rating` `descriptive`. The fourth is rated `not_attested` in the response.